`text_editor_20250728` is a version of the text editor tool, which lets Claude view and modify text files through the Messages API. Including it in a request adds input tokens beyond the base tokens, and the amount depends on the model:

| Models | Additional input tokens |
| --- | --- |
| Claude 4.7 and later models, Claude Mythos Preview | 974 |
| Claude 4.6 and earlier models | 745 |

These extra tokens follow the standard input token pricing of the model in use.